At a freight-forwarding company, three engineers have each uploaded instruction packages for agents that handle customs paperwork. They track the uploads in a shared spreadsheet, and nobody trusts that it is current.

They can ask Claude Platform directly. These packages are skills, meaning agent instructions in the `SKILL.md` format that attach to Claude Managed Agents agent definitions, and the Skills API lists them with a `GET` on the collection path:

```
GET /v1/skills
```

This is the List Skills operation. It shares its path with Create Skill, and only the HTTP method differs: `GET /v1/skills` lists, while `POST /v1/skills` creates. Listing skills is also distinct from listing the revisions of a single skill, which is done with `GET /v1/skills/{id}/versions`. A small script that calls `GET /v1/skills` can take over the spreadsheet's job.